**What does one line in the Claude spend CSV represent? And what is "Office Agents"? We never bought anything with that name.**

Each row in the spend report exported from Claude Team or Enterprise Analytics is one person's usage of one model. Spend in that row is summed over the entire date range you chose for the export, so rows are not daily entries. The identifying fields are the user's email, account UUID, product, model and model family. Product takes values such as Chat, Claude Code, Cowork or Office Agents. Office Agents is a grouping that aggregates usage from the Claude add-ins for Excel, PowerPoint and Word.